Waiting for technical resources and competing with existing product priorities are two obstacles to getting an internal tool, landing page, experiment or campaign built at work. Lovable, an app building platform powered by Claude, claims in its Claude Marketplace listing to avoid both, by giving everyone in the workplace a means to build those things on their own. The listing files this under "Build internal tools".